**In our monorepo chat tool, a teammate typed "what does billing/retry.py do?" and Claude replied from the filename alone. How do I force a look at the file first?**

Give Claude a rule that makes reading come before answering. Anthropic's prompting guidance for current Claude models, including Claude 4.6 and later and Claude Haiku 4.5, has a block for agentic coding wrapped in `<investigate_before_answering>` tags. It opens like this:

```text
<investigate_before_answering>
Never speculate about code you have not opened. If the user references a specific file,
you MUST read the file before answering. Make sure to investigate and read relevant
files BEFORE answering questions about the codebase.
</investigate_before_answering>
```

Those sentences set three rules. Claude doesn't guess about unopened code, it reads any file the user names, and it reads the relevant files before answering broader codebase questions. The second rule covers your `billing/retry.py` case.